**Q: What do XML tags in a Claude prompt actually do?**

They work as delimiters: markers that show where one part of the prompt begins and where it ends. If you write `<docs>` before a passage and `</docs>` after it, Claude can see that everything between the two markers is a single unit with a single role. These boundaries help Claude understand how the prompt is organized and what you intend by it, and that better understanding leads to responses that are more consistent and more accurate. With a simple prompt the improvement may not be dramatic.